Reading thousands of legal documents by hand is slow and costly. When a team faces that load during due diligence, contract analysis, or litigation discovery and wants the review done both efficiently and affordably, that need signals that a large language model is worth using. Claude answers it through legal summarization: it processes big document collections quickly and cuts the hours and money that reviewers would otherwise spend.